A math tutoring site has a side panel labelled "How the tutor worked it out". Answers from Claude Opus 5.6 stream in normally, yet the panel stays blank on every question.

Many Claude models omit the thinking summary by default. The `display` setting inside the Messages API's `thinking` parameter determines what text the streamed `thinking_delta` events carry. Its value `"omitted"` means no text, and it is the default on Claude 4.7 and later models and on Claude Mythos Preview. Under `"omitted"`, a thinking block that holds reasoning still streams at least one `thinking_delta`, but with an empty `thinking` string.

To fill the panel on these models, the streaming request has to ask for the summary explicitly. In the Anthropic Python SDK, the argument to `client.messages.stream()` is:

```python
thinking={"type": "adaptive", "display": "summarized"},
```

The panel then has reasoning text whenever Claude determines that it will think.